**GitLab's Claude for Work pilot: satisfaction**

GitLab ran an initial pilot program with Claude for Work, the Claude Enterprise plan, and surveyed team members about it. According to Anthropic's case study of GitLab, 98% of the team members surveyed reported being satisfied or very satisfied with Claude for Work. The figure covers the people who were surveyed, and it combines the two ratings, satisfied and very satisfied, into one number.